**Q: Putting together a launch checklist for a Claude Managed Agents deployment that limits web search to approved sites. How many beta headers go on it?**

One: `managed-agents-2026-04-01`. Web domain restrictions are the `allowed_domains` and `blocked_domains` lists that control which hosts the `web_search` and `web_fetch` tools can reach. Using them through Managed Agents, where the feature is in Beta, requires that header, and it is the only required beta header listed for the feature.

The requirement belongs to Managed Agents alone. If part of your system sets the same lists on tools in Messages API requests, those requests have no listed header requirement for domain restrictions, and the feature's status there is Available.